Ninety percent of users feeling more confident with an AI-assisted feature is one of four expected benefits that an accounting firm attached to its first Claude use case. The others were 65% less time writing rejection notes, a 60% drop in the need for follow-up clarifications, and annual savings of thousands of hours firm-wide. All four describe Armanino's Claude-powered document request explainer, as reported in Anthropic's case study.